# DPoP with enterprise-managed authorization

DPoP, the MCP Inspector's per-server option for sender-constrained tokens (an experimental MCP extension, off by default), covers only part of the enterprise-managed authorization flow. That flow has three steps: signing in at the enterprise IdP, exchanging the sign-in for an ID-JAG credential, and redeeming the ID-JAG at the resource authorization server. With DPoP on, the redemption is signed and the resulting token is presented with DPoP proofs. The IdP sign-in and the ID-JAG exchange are not signed.